A dog groomer wants a booking app for her clients. She has never written code and does nearly everything on her phone between appointments, so she wonders whether someone like her could build and release an app at all.

Vibecode is made for this case. Anthropic's Claude Platform customer case study describes it as a platform that teaches people how to design, build, and publish production-ready apps entirely from their phone. The work happens through natural conversation with Claude, and the user does not write a single line of code.

In practice, the groomer would describe what she wants in plain language inside the Vibecode app, and Claude would translate that description into a working mobile application. Design, building, and publishing are all steps that the platform covers from the phone.